A government affairs associate needs to follow legislation moving through the House and Senate, including committee reports, and wonders whether a simple news feed will be enough. According to the Regulatory Source Catalog in the regulatory-legal plugin of Anthropic's claude-for-legal repository, there are two routes. The Congress.gov JSON API covers federal bills, laws and committee reports:

```
https://api.congress.gov/v3/bill
```

It requires a free key, available at api.congress.gov/sign-up. Congress.gov also offers pre-built RSS at congress.gov/rss, but those feeds are narrower: they cover bills presented to the President, most-viewed bills and floor activity. Because the associate wants committee reports as well as bills, the API fits the job better than the RSS feeds. The catalog, written for the reg-feed-watcher skill, verified its URLs as of May 2026.